A support engineer named Victor is reviewing old tickets from after his company blocked command-line plugin and MCP loading. One says cloud sessions refused to start. Another says a Claude Tag session had lost its Slack tools.

Both match earlier Claude Code behavior with the managed setting `disableSideloadFlags` on. Before v2.1.239, a server-delivered `--mcp-config` blocked a cloud session from starting. From that version on, the session starts and Claude Code ignores those entries, apart from exempt ones.

The Slack problem lasted longer. Claude Code drops server-delivered MCP entries at startup and server-delivered MCP updates mid-session, and before v2.1.268 both drops also removed a Claude Tag session's Slack tools. Those tools are exempt from v2.1.268 onward. If either symptom reappears, Victor should check which Claude Code version is involved.